A customer support chatbot sends simple order-status questions to a cheaper Claude model and hands billing disputes to a stronger one, all inside the same conversation. Its developer has already made sure the harness never rewrites earlier messages, and assumes that this is the only thing the Claude API verifies when `thinking` blocks (the model's earlier reasoning) are sent back.

There is a second test. Besides the prefix check, which asks whether the conversation before a block is unchanged, the API applies a model check: can the model now answering read blocks from the model that produced them? The two checks share the same response. Any harness that routes one conversation to several models meets the model check, whether it routes easy turns cheaply, falls back when the primary is unavailable, or upgrades from the starting model. The developer should review each route against both checks.